Which models on Amazon Bedrock (bedrock-runtime) let a request ask for a leaner or a more thorough response? Seventeen do, through the Messages API alone, with no Managed Agents listing: Claude Haiku 5.5; Claude Sonnet 4.6, 5, 5.5 and 5.6; Claude Opus 4.5, 4.6, 4.7, 4.8, 5, 5.5 and 5.6; Claude Fable 5, 5.1 and 5.2; and Claude Mythos 5.1 and 5.2. Claude Mythos 5 is not among them. A request makes that choice with the effort parameter, `output_config.effort`, which governs how many tokens Claude spends.